**New to this. What will the output of `/apollo:prospect` look like when it finishes?**

The Apollo plugin's prospect skill shows a ranked table of leads with nine columns:

```
| # | Name | Title | Company | Employees | Revenue | Email | Phone | ICP Fit |
|---|---|---|---|---|---|---|---|---|
```

ICP Fit rates how well each lead matches your ideal customer profile (ICP). Below the table comes a summary in the form "Found X leads across Y companies. Z credits consumed." That line gives you the lead count, the number of companies those leads belong to, and the credits that the run used.